Workspace keys and service account keys are the two Claude Platform API key types that keep working after a person is removed. A workspace key is a legacy key without an owner, and it continues to work when a user is removed from the workspace. A service account key keeps working even if the user who created it is removed. That second type has its own cutoff: it stops working in a workspace shortly after the service account itself is removed from that workspace.